The Referent plugin for law firms, listed in the Claude marketplace, includes one connector and four skills. The connector is also named Referent, and it connects to `mcp.referent.law`. The skills are `billing-prep`, `matter-brief`, `matter-intake`, and `time-entry`, which deal respectively with pre-bill review, getting up to speed on a matter, opening new clients and matters, and capturing billable time.